**New to Claude Projects. I want one for our firm's contract reviews, but what do I actually ask Claude to make?**

Begin by uploading your playbook, your standard template and your list of unacceptable terms. Then ask Claude for two deliverables. The first is a review standards guide, a reference document capturing your firm's voice, tone and structure, which you upload to the Project knowledge (the documents Claude references in that Project). The second is a set of project instructions to paste into the Project's custom instructions field. Those instructions tell Claude to reference the standards guide and apply your firm's approach. For NDAs, you might request an "NDA Review Standards Guide" plus matching instructions.